**Q: I assumed Netomi's ADX was a marketing tool that just picks promotions. Is that all it weighs?**

No, marketing is one of three areas. According to Netomi President Justin Wexler, as customers explore a brand's site, ADX (short for Agentic Digital Experience) weighs competing priorities across marketing, commerce, and service, and it adapts the experience around them. The priorities come from the brand's digital teams, who define what the brand wants to achieve and the trade-offs it is willing to make. They refine those priorities over time in Cortex, the Claude-powered interface in Netomi's ADX Studio.